**My agent hit a few thread errors in a row. Did those attempts burn tokens or at least push back the thread's expiry?**

Neither. On the Claude API, the beta message threads feature has five error codes: `thread_not_found`, `thread_fingerprint_mismatch`, `thread_already_continued`, `thread_continue_in_flight`, and `thread_unsupported_request`. All five come back before the model runs, so the rejected request uses no tokens. The thread stays as it was, and so does its expiry time, which means a rejected attempt doesn't keep an idle thread alive.

As for requests that succeed, adding `thread` changes neither pricing nor rate limits. What threads offer is smaller requests and a lower, steadier time to first token as the conversation grows.